**Q: We're a mid-sized financial firm about to bring in Claude. Is there a recommended order for doing this, or does everyone improvise?**

There is a recommended order. Anthropic's guide "Claude for the financial industry" includes a Claude adoption roadmap, which says most successful Claude rollouts follow the same three-phase sequence. First, the team lays the foundation for a pilot program. Second, it runs the pilot. Third, it scales out to the rest of the organization. Anthropic's recommended adoption playbook maps out these phases, which the roadmap labels "Lay the foundation," "Pilot" and "Scale." The sequence is Anthropic's description of what most successful rollouts do, with organization-wide deployment coming only after a pilot has been prepared and run.